On Claude Sonnet 5.5, `between_tools` is the thinking type that removes up-front thinking, and the Claude API restricts which effort levels it can be paired with. Effort is the main control for how much the model thinks. A request carrying `thinking: {"type": "between_tools"}` is accepted at `high` effort or below. Combine it with `xhigh` or `max` and the API responds with a 400 error.